**What exactly does `workflows: null` do on a `multiagent_20261001` agent in Claude Managed Agents? It reads like "off" to me.**

It means on. In Claude Managed Agents (beta), dynamic workflows, which let an agent start a workflow run for work with many pieces, are enabled by default on the `multiagent_20261001` type. The default takes effect in these cases:

- You create the agent without `workflows`, or with `workflows: null`.
- You switch an existing agent to this type without `workflows`, or with `workflows: null`.
- An update sends `workflows: null`.

Even when enabled is what you want, write the `workflows` setting out explicitly instead of relying on the default. Turning it off takes `workflows: {"type": "disabled"}`. If you leave workflows on, add a system-prompt line saying when to start a run.